On December 14, 2026, Claude Enterprise organizations gained a beta feature that selects a model on a member's behalf. Its home is the unified Claude experience, Anthropic's name for chat and Cowork brought together. Anthropic describes the feature as a model router, and the members who have it find it listed in the model picker under the name "Auto."